Turning on read-only mode for Claude Tag, which takes an organization owner, stops most manual changes to the settings that control Claude in Slack. That makes it a useful companion to a sync from version control, where hand edits between runs would pull channels away from the repository. API requests aren't blocked by the mode, so a sync that uses the Claude Tag API (beta, Claude Enterprise organizations only) continues to apply its configuration. The mode covers most manual changes, not all of them.